The Sid `TranscriptsWritesNamingTheKey` marks the grant for saving transcripts in the Enterprise Frontier Safeguards (EFS) CloudFormation template for a customer-held S3 bucket on Claude Platform. It allows `s3:PutObject` on `transcripts/*` when the session's source identity (its job label) is `anthropic-efs-transcripts`, the request asks for `aws:kms`, names the stack's key by full ARN and carries `If-None-Match`. Every transcript is therefore encrypted under that key, and S3 refuses a write onto a taken name.

```yaml
Condition:
  StringEquals:
    aws:SourceIdentity: anthropic-efs-transcripts
    s3:x-amz-server-side-encryption: aws:kms
    s3:x-amz-server-side-encryption-aws-kms-key-id: {"Fn::GetAtt": [RetentionKey, Arn]}
  "Null":
    s3:if-none-match: "false"
```